**What Claude Tag routines are for**

Routines in Claude Tag are scheduled tasks meant for work that should happen continuously, at times you choose, without your asking on each occasion. One example is a weekly report built from the team's tools. Another is a daily check that posts only when something needs attention. A routine replaces the habit of tagging Claude for the same task every week, since you set it up once and it then runs without you.